An operations director at a consultancy is deciding which departments should try an AI assistant first, and he wants outside numbers that resemble real departments. Anthropic's May 2026 sample of Claude Cowork sessions offers four that the company says map cleanly onto recognizable knowledge-work functions. Research and intelligence work made up 6.4% of sampled sessions. Data analysis and business intelligence came to 5.8%, sales and revenue operations to 4%, and legal and compliance work to 1.3%. These line up with familiar teams even though the taxonomy labeled sessions by the work performed and not by job title. The director should quote each figure as a share of the sessions Anthropic sampled between May 11 and 31, 2026, since the report gives no absolute volumes.